On a laptop somewhere, a hobbyist is writing a Java tool that organizes birdwatching notes with an AI agent. Her draft has a string constant at the top of the class, waiting for an API key to be pasted in.

The Anthropic Java SDK, which provides access to Claude Managed Agents under its beta namespace, makes that constant unnecessary. The default way to initialize the client reads credentials from the environment:

```java
import com.anthropic.client.okhttp.AnthropicOkHttpClient;

var client = AnthropicOkHttpClient.fromEnv();
```

This form is preferred for local development, and a key should not be hardcoded. She can delete the constant and supply credentials through `ANTHROPIC_API_KEY`, `ANTHROPIC_AUTH_TOKEN` or an `ant auth login` profile. The resulting `client` is the object on which she later calls `client.beta().agents()` and `client.beta().sessions()`.